Someone who wants Claude to look into wallets, tokens, transactions, smart contracts, event logs, blocks or gas on any of more than 60 EVM (Ethereum Virtual Machine) chains can add a connector from the Claude marketplace for that purpose. The connector is Etherscan, named after the block explorer it draws on. By the marketplace listing's own claim, no other block explorer in crypto is used more.